**Q: How long should a screen take with Anthropic's deal-screening skill?**

The intended scale is minutes. Among its important notes, the deal-screening skill in the private-equity plugin of anthropics/financial-services says: "Speed matters — screening should take minutes, not hours". The rest of the skill is sized for that pace. The company description runs 1-2 sentences, the bull and bear cases have 2-3 bullets each, and the output is a one-page memo. Its listed uses are reviewing new deal flow, triaging inbound materials and deciding whether to take a first call.